**Q: Did Anthropic's Enterprise Admin Console get support for anything beyond Claude Desktop?**

Yes. Anthropic's changelog entry of November 20, 2026 announced that the Enterprise Admin Console added Claude Code and Claude for Excel, PowerPoint, Word, and Outlook. The addition was released in beta. An admin who already manages Claude Desktop from the Enterprise Admin Console can now manage Claude Code and those four Microsoft 365 products from the same place. In practice, that means turning on organization sign-in for Claude Code and for the add-ins, and handling the add-in's settings in the console.